# How to create a Compliance Access Key in claude.ai

A Compliance Access Key is the credential that Claude Enterprise organizations use to call the Compliance API. The Compliance API must be enabled before you start.

**1. Settle the coverage.** A single-organization key reaches that organization and nothing else. A parent-organization key reaches every organization under the parent, which is the organization that centralizes identity, SSO and SCIM for a Claude Enterprise tenant. The steps below produce a single-organization key. A parent-organization key follows the Centralized Management procedure instead.

**2. Sign in.** Use the claude.ai account of the organization's primary owner or of an organization owner.

**3. Open the key list.** Go to **Organization settings**, then **API** (`claude.ai/admin-settings/api-access`), and find the **Keys** section. If the page is missing, your role cannot create these keys or the Compliance API is not enabled for your organization. The same two causes explain a creation form that offers no compliance scopes.

**4. Create the key.** Click **Create key**, give the key a name, select at least one scope, and click **Create**.

**5. Save the secret.** It begins with `sk-ant-api01-`, and this is the only time the full value appears. Copy it into your secrets manager before moving on.

**6. Export it for shell work.** Anthropic's Compliance API shell and cURL samples look for this variable:

```bash
export ANTHROPIC_COMPLIANCE_ACCESS_KEY=sk-ant-api01-...
```

If you also provision a Console Admin API key (`sk-ant-admin01-...`), put it in `ANTHROPIC_ADMIN_KEY` so that it does not overwrite this one.